**Q: I already turned on prompt caching with `cache_control`, so I expected fast replies from Claude. Why is the very first question about my big document still slow?**

With standard prompt caching on the Claude API, nothing is cached until a request carries the context. The first request with a large context therefore does two jobs after the user submits: it creates the cache and it generates the response, which makes time to first token long. Speculative prompt caching, a Claude Cookbook pattern, moves the first job earlier. A 1-token request loads the context into the cache while the user is still typing, so after submission the API works from a warm cache and only has to produce the answer.